Inside a Claude Managed Agents `session.usage` event are the session's cumulative token totals and its `list_cost`. The `list_cost` value is an object of the form `{amount, currency}`, rounded to the nearest cent. The event also echoes the session's `budget`, but only for a session that has one set, so code that parses the event should not assume the echo is always there.